**Q: I figured `claude -p` was a stripped-down mode that ignores my project config. So why does it appear to follow my CLAUDE.md?**

Because `-p` removes the interactive UI, not the context. Used alone, the `-p` flag (headless or non-interactive mode in Claude Code) loads the same context an interactive session would: hooks, skills, plugins, MCP servers and the CLAUDE.md file.

The flag that skips all of those is `--bare`. Add it when you want the run to leave them out:

```bash
claude -p "summarize the changes in this diff" --bare
```

Set `ANTHROPIC_API_KEY` before doing so, since bare mode does not use your subscription login.